**After a failover we add "You are the backup model" to the system prompt. Could that explain `system_rerendered` on later Claude requests?**

Yes. Preserved thinking checks that the conversation before a replayed `thinking` block is unchanged. Changing `model` alone never fails that prefix check, but whatever your harness changes alongside the switch can.

A fallback banner that persists past the switch is a re-rendered prompt, and so is a prompt keyed to whichever model answered last. A tool list re-rendered in the same way, or thinking stripped at the switch, also counts. These breaks are reported as `system_rerendered`, `tool_set_changed`, `tool_schema_changed` or `predecessor_missing`. Look for prompts or tool lists that vary with the route and for filters that remove thinking on a switch.